**I tried `claude --bg -p "fix the tests"` to run a job in the background and it got rejected. Doesn't the prompt go after `-p`?**

Not with `--bg`. To start a Claude Code session straight in the background from your shell, pass `--bg` (long form `--background`) and give the prompt as the positional argument:

```bash
claude --bg "investigate the flaky SettingsChangeDetector test"
```

Claude Code rejects `--bg` combined with `-p` or `--print`, and it does so before any session is created. The reason is that `--print` never starts the interactive session that `claude agents` attaches to. That command opens agent view, the research-preview screen for managing background sessions. Drop the `-p` and keep the quoted prompt.